**The `url` field is the only place for URLs in MCP elicitation (SEP-1036)**

The `url` field of a URL mode elicitation request is the sole location where Model Context Protocol proposal SEP-1036 (created 2025-07-22, preserved as a historical record) allows a URL; form mode requests may not contain them. Stating this explicitly improves the client's security posture and lets implementers build UX patterns consistent with the security model. A client could, for example, refuse to render a URL in a form mode request as a clickable hyperlink, lowering the chance that a user clicks a malicious URL from a malicious server.